The revocation request in the beta for signing in with Claude is a POST to `https://auth.claude.com/v1/oauth/revoke` with a JSON body. It permanently ends a sign-in connection, the lasting link between an app and a user's Claude account. The body carries `token` (the user's newest refresh token), `client_id`, and client authentication. For a client that authenticates with a client assertion, the JSON body built in Python looks like this:

```python
json={
    "token": os.environ["USER_REFRESH_TOKEN"],
    "client_id": "clid_01ABcDeFgHiJkLmNoPqRsTuV",
    "client_assertion_type": "urn:ietf:params:oauth:client-assertion-type:jwt-bearer",
    "client_assertion": assertion_file.read_text().strip(),
}
```

Here `assertion_file` is a `Path` to the file holding the assertion.